**Working backward: tracing a Python call to Claude in Microsoft Foundry to its origins**

This Python script sends one message to Claude Opus 5.6 in Microsoft Foundry with an API key. Three of its values come from work done in the Foundry portal at `https://ai.azure.com/`.

```python
import os
from anthropic import AnthropicFoundry

client = AnthropicFoundry(
    api_key=os.environ.get("ANTHROPIC_FOUNDRY_API_KEY"),
    resource="example-resource",
)

message = client.messages.create(
    model="claude-opus-5-6",
    max_tokens=1024,
    messages=[{"role": "user", "content": "Hello!"}],
)
print(message.content)
```

**The key came last.** It is the **Key** on the deployment's **Details** tab, shown with the **Target URI**, the endpoint URL. With the **New Foundry** toggle on, you reach the deployment through **Build** > **Models**. With the toggle off, the classic layout lists deployments and endpoint details under **My assets** > **Models + endpoints**. The script passes the key explicitly, although the Foundry client also reads `ANTHROPIC_FOUNDRY_API_KEY` on its own when that variable is defined.

**The `model` value came before that.** It names a deployment, created by finding a Claude model under **Discover** > **Models** (classic: **Model catalog**) and deploying it. The string `claude-opus-5-6` fits a deployment that kept the model ID as its name. A deployment with a custom name needs that name here instead.

**The `resource` value came first.** Someone created or selected a Foundry resource and noted its name before deploying a model inside it. Swap `example-resource` for that name. A key alone is not enough for the client: it also requires this resource name or a base URL such as `https://example-resource.services.ai.azure.com/anthropic/`.

Read forward, the sequence is resource, resource name, deployment, then Target URI and Key.